**Review my Kubernetes backup plan for self-hosted Claude Managed Agents?**

*I'd take `database.url` from the server values file, keep the password in it, and leave the certificate paths alone.*

All three parts need attention. Use `migrate.database.url` from the server values file, and fall back to `database.url` only when that isn't set. Remove the password, because the command prompts for it. Point any certificate path at a copy on the machine where you run the backup. Then run this, with the old release's number as `<old-version>`:

```bash
set -o pipefail
PGSSLMODE=require pg_dump -d '<connection-string>' -Fc \
  | age -r "$(cat cma-backup.agepub)" -o cma_server-<old-version>.dump.age
```

`cma-backup.agepub` is your public backup key. Pick an unused output name, because `age` overwrites existing files.